The appropriate support team for the user's device is the contact for an age that was reported incorrectly to the Claude mobile app. The app's minimum age message appears when the App Store or Play Store identifies a user as under 18. Because Anthropic cannot access or change app store account information, a user who thinks the age is wrong has to take the matter to that team.